# Frontmatter, Bodies and Plain YAML: What Each `ant apply` File Contains

The `ant apply` command of Anthropic's CLI (version 2.18.0 or later) turns repository files into Claude Managed Agents (beta) resources. A typical repo shows three file shapes.

**Markdown with frontmatter** serves agents and deployments, both of which pair settings with prose. In `agents/summarizer.md`, the frontmatter is the agent config and the text below it is the system prompt:

```markdown
---
name: Summarizer
model: claude-sonnet-5-6
tools:
  - type: agent_toolset_20260401
    default_config: {permission_policy: {type: auto}}
    configs:
      - {name: web_fetch, enabled: false}
      - {name: web_search, enabled: false}
---

You are a helpful assistant that writes concise summaries.
```

A file such as `deployments/nightly.md` looks alike but reads differently. Its frontmatter is the deployment create body, and its Markdown text is the message that opens every run, not a system prompt.

**Plain YAML** serves environments, memory stores (`memory_stores/notes.yaml`) and vaults. An environment file is the environment create body:

```yaml
# environments/cloud.yaml
name: summarizer-env
config: {type: cloud, networking: {type: limited, allow_package_managers: true}}
```

Vault files are deliberately small. `vaults/team.yaml` carries `display_name` and, optionally, metadata. It creates the container only, so credentials are never written there.

**A directory** serves a skill: `skills/pr-summary/` qualifies because `SKILL.md` sits at its root.

One further file, `claude-lock.json`, defines no resource. `ant apply` writes it, and it is committed alongside the others.